One heavy user in a Claude Enterprise organization may need a limit different from the inherited default. The Spend Limits API handles this with a per-user override: supply the member's user ID in a scope of type `"user"` (other scope types are not accepted) and the limit as a string of minor units, such as `"120000"` for $1,200.00 USD. The endpoint is `POST /v1/organizations/spend_limits`, exposed in the Python SDK as `set`, and the Enterprise Admin API key must have `write:spend_limits`.

```python
import anthropic

client = anthropic.Anthropic()

client.beta.organization.spend_limits.set(
    scope={"type": "user", "user_id": "user_01JkLmNoPq"}, amount="120000"
)
```